Sometimes the halt control in a bookkeeping app for freelancers works instantly, and sometimes the agent seems to carry on for a while. The developer suspects that some requests are being lost and thinks about adding retries.

The difference comes from how Claude Managed Agents (beta) applies a `user.interrupt` event. A model response in progress stops immediately, but the interrupt can take longer to apply while tool calls are running. Until the agent applies it, the session stays `running` and the interrupt's `processed_at` timestamp stays `null`, which is `None` in Python. You can check it in the event history:

```python
events = client.beta.sessions.events.list(session.id, types=["user.interrupt"])
for event in events.data:
    print(f"[{event.type}] {event.processed_at}")
```

An interrupt that prints `None` is still pending. The app can show "Stopping" during that time and switch its label once the timestamp is set.